The Claude Cowork EDR sensor beta installs nothing until IT deploys a supported vendor's sensor through MDM. Anthropic stated this condition when it announced the beta on November 2, 2026. The sensor is an endpoint detection and response (EDR) sensor, and once deployed it runs inside the virtual machine where Claude Cowork runs code on the user's computer.